A developer at an insurance firm maintains a .NET chat assistant that walks customers through claims. Every turn uploads the entire conversation again, and the requests keep growing. Message threads, a beta feature of the Claude Messages API, keep the conversation on the server for a short time so that later requests carry only new messages. The C# SDK (`Anthropic` 13.2.0 or later) wraps the feature in a helper:

```csharp
// create the helper
client.Beta.Messages.Thread(new ThreadCreateParams { ..., Messages = [] })

// send each turn
await thread.Send(...)
```

`Thread` is an extension method in `Anthropic.Helpers.Beta`, so the code needs that namespace. The `Messages` property of `ThreadCreateParams` is required, which is why the call passes an empty list. The helper adds the beta header `message-threads-2026-08-12`, creates the thread on the first turn and continues it on later ones.